In Claude Managed Agents (beta), `/mnt/session/outputs/` holds what an outcome produces. An outcome is a goal with a rubric, sent as `user.define_outcome`, and the agent writes its deliverables, such as a report or a dataset, into this directory. The location depends on the environment: self-hosted sandboxes have no such directory, so client code for them cannot count on the path being there.